**Q: I'd like the code Claude writes and runs to call my own tools directly. Which capability flag tells me whether a model can do that?**

Look at the top-level `code_execution` capability in the Claude Models API. It reports whether code that Claude runs in the code execution tool can call the request's other tools, as in programmatic tool calling.

Don't confuse it with `server_tools.code_execution`, a different check that reports whether the model accepts at least one version of the code execution tool. The two can differ, as they do for Claude Haiku 4.5:

```
server_tools.code_execution.supported   true
code_execution.supported                false
```

Claude Haiku 4.5 accepts the code execution tool, but code it runs there can't call the other tools in your request.